# How to add a marketplace and configure a plugin in the Claude Code VS Code extension

Plugins extend Claude Code with skills, agents, hooks, and MCP servers, and they come from catalogs called marketplaces. In the VS Code extension you manage both from the plugins dialog.

**1. Open the dialog.** Type `/plugins` in the prompt box. Whatever you change here applies to the sessions open in that VS Code window.

**2. Add the marketplace.** On the **Marketplaces** tab, enter a GitHub repository, a URL, or a local path. On the same tab, the refresh icon updates a marketplace's plugin list and the trash icon removes a marketplace. Removal can uninstall plugins, so check the installed plugins that the prompt names before you confirm.

**3. Install the plugin and complete the form.** After an install from the plugins dialog, a form asks for the plugin's required configuration options that aren't set yet and have no default.

**4. Set or change options later.** Click the **Configure options** gear icon on the plugin's row. Some rows have a **More actions** (three dots) button instead; in that case, select **Configure options** from its menu. This route reaches any option.

**5. Handle secrets.** The form masks sensitive text fields. A secret you saved earlier appears as **(unchanged)**, and leaving that field blank keeps the saved value.

**6. Save.** Once you save changes in the form that **Configure options** opens, the open sessions reload their plugins, and the plugins dialog shows **Restart Claude to apply plugin changes**.